**When an MCP tool call's response never arrives**

A missing reply to `tools/call`, the Model Context Protocol (MCP) request that invokes a tool, does not prove that nothing happened. The server may have executed the tool before the response was lost, and a repeated call can apply the same effects again. A client following MCP 2026-07-28 therefore has to judge whether retrying is safe. If the tool belongs to a trusted server, two annotations can inform that judgment: `readOnlyHint` and `idempotentHint`.